`deployment.paused` and `deployment.unpaused` mark a Claude Managed Agents deployment stopping and resuming its schedule, as beta webhooks. A pause can be requested, or it can happen automatically after a scheduled run fails with an unrecoverable error, an archived subagent or archived environment being examples. Rate limits and other recoverable failures cause no pause. Related events are `deployment.created`, for a new scheduled deployment, and `deployment.updated`, for changed properties such as the schedule.